**One matter from opening to archive**

This timeline follows a matter with the slug `acme-msa-2026` through the `matter-workspace` skill of the commercial-legal plugin in Anthropic's claude-for-legal GitHub repository. The skill gives each engagement its own folder, named by a slug, and offers five subcommands, all of which appear here.

**Opening.** The lawyer runs `/commercial-legal:matter-workspace new acme-msa-2026` and a short intake follows. For matter type the choices are vendor MSA, customer agreement, NDA, SaaS subscription, amendment, renewal or other, and the lawyer picks vendor MSA. For confidentiality the levels are standard, heightened or clean-team, with heightened prompting extra care in cross-matter settings, and the lawyer picks standard.

**Files created.** The skill directs Claude to fill in `matter.md` from a template, start `history.md` with one "Opened" entry and leave `notes.md` empty.

**Activation.** Creating a matter does not make it active. Claude is told to ask first, and the lawyer accepts by running `/commercial-legal:matter-workspace switch acme-msa-2026`.

**Working period.** `matter.md` carries the client, counterparty, matter type, key facts and overrides. Events, decisions, drafts and reviews belong in the dated log in `history.md`, free-form notes in `notes.md`, and skill outputs in the optional `outputs/` subfolder. Running `list` prints a table of matters with their status and the active one marked. Running `none` detaches from the matter for practice-level work.

**Closing.** `/commercial-legal:matter-workspace close acme-msa-2026` records the close date in `history.md` and moves the folder from `matters/acme-msa-2026/` to `matters/_archived/acme-msa-2026/`. The subcommand never deletes, and the archived matter can still be read for retention and conflicts purposes.